**Prompts work through the gateway, but the speed option doesn't**

Rashid maintains the network for a media company. All Claude traffic goes through an LLM gateway, an intermediary that `ANTHROPIC_BASE_URL` points Claude Code to, and the firewall blocks direct connections to Anthropic. Developers get answers normally, yet they can't switch on quicker responses that the organization has enabled.

The feature is fast mode, which makes supported models up to 2.5x faster at a higher cost per token. Before offering it on the Anthropic API, Claude Code checks whether the organization has it available. That check goes directly to `api.anthropic.com` and doesn't follow `ANTHROPIC_BASE_URL`.

Inference requests therefore reach Claude through Rashid's gateway while the check fails at the firewall. The check does use a configured HTTP proxy, so it fails only if the host is unreachable that way too. Rashid can allowlist direct egress to `api.anthropic.com` or set `CLAUDE_CODE_SKIP_FAST_MODE_NETWORK_ERRORS=1`.